**Q: I'm new to this. Is there a recommended sequence for running Zoom Virtual Agent inside an Android WebView, from start to finish?**

A: Yes. The Zoom plugin for Claude, found in the partner-built folder of Anthropic's knowledge-work-plugins GitHub repository, has a virtual-agent skill that sets out an Android WebView lifecycle in seven steps:

1. Build an intent with the URL and policy flags.
2. Configure the WebView, with `JavaScriptEnabled` and optional multi-window support.
3. Inject the user context config before page interaction.
4. Inject the bridge script on `zoomCampaignSdk:ready`.
5. Handle callbacks via `@JavascriptInterface`.
6. Route URL actions and handoff payloads.
7. Close the view and clean references on exit.

The sequence covers the whole life of the view, beginning with the intent and ending with cleanup when the app exits it.